Joining a Zoom Video SDK session with the Zoom plugin's Windows C++ example takes four pieces of configuration: a JWT token, the name of the session, a session password and a user name. The program loads them from JSON under the keys `jwt`, `session_name`, `password` and `user_name`. In the Session Join Pattern example, the values shown for those keys are placeholders only: a shortened token, `"my-session"`, an empty string and `"Bot"`. The file that holds the four settings is named `config.json`.